Claude Mythos 5.2 offers the capabilities of Claude Fable 5.2 at identical specifications and pricing. What sets it apart is who can use it: only organizations verified through Anthropic's verification programs, of which the Cyber Verification Program is one example. To request access, an organization applies to the program that covers its use case or contacts its account team.